An operations coordinator at a logistics firm asks Claude for help with a project and finds himself pasting in chat messages, then a planning document, then numbers from another system. Even after all that, he still has to carry out the next steps by hand.

The Type plugin in the Claude marketplace addresses this gap. Type is a shared workspace for teams, and according to its listing, the plugin connects Claude to four things: the team's conversations, documents, skills, and business tools. The stated purpose is that a team can "move from understanding the work to getting it done." For the coordinator, the messages, the planning document and the system's numbers fall under the kinds of material that the listing names, so he could reach them through the connection instead of copying them in.